**Q: We're a tiny marketing team with no data person. What day-to-day changes did Supermetrics see among customers using its Claude connector, and did small teams benefit?**

Supermetrics reported several shifts across its customer base in Anthropic's case study. Daily pacing checks arrived in Slack, replacing a monthly scramble for marketing or data teams. Anomaly alerts caught click-through drops before a client asked about them. Teams that had optimized weekly began optimizing daily, which freed time for strategy and creative work. On small teams specifically, Supermetrics said that solo marketers and small teams who never had a data specialist to turn to got the same capabilities as everyone else.